**Q: I chose my cloud environment with `/remote-env`, so that should apply everywhere. Why does one repo send my Claude Code cloud sessions to a different `env_` environment?**

Your pick doesn't win everywhere. `/remote-env` saves it as `remote.defaultEnvironmentId` in your user settings, `~/.claude/settings.json`. An ID that starts with `env_` names an Anthropic-hosted environment, and such an ID is valid in any Claude Code settings file: user, project, local, or managed. It follows the standard settings precedence, under which a value in a repository's project settings overrides the user-level one.

Check the repository's `.claude/settings.json` for something like this:

```json
{
  "remote": {
    "defaultEnvironmentId": "env_0123abcd"
  }
}
```

Self-hosted IDs, which start with `ccpool_`, behave differently: Claude Code ignores them in project and local settings.